**`SimpleDirectoryReader` in the Claude Cookbook LlamaIndex RAG notebook**

`SimpleDirectoryReader`, a class imported from `llama_index.core`, loads documents from a folder in the Claude Cookbook notebook "RAG pipeline with LlamaIndex" (Python, March 1, 2024). The notebook points it at `./data/paul_graham`, the directory holding its sample essay, and calls `load_data()`. The returned `documents` are what the retrieval-augmented generation (RAG) pipeline with Claude indexes in the next step.

```python
from llama_index.core import SimpleDirectoryReader

documents = SimpleDirectoryReader("./data/paul_graham").load_data()
```